Showing users what an agent notes between tool calls takes two things on the Claude API: a display value and a beta. These notes are progress updates, and the models that write them return them as thinking blocks that are empty by default. Set `display` in `thinking` to `"updates"`, and opt in with `thinking-display-updates-2026-08-18`. If you get the 400 error `thinking.{type}.display: Input should be 'summarized', 'omitted'`, either that beta is missing or the `display` value isn't one the API knows.